**Q: We use the Claude Console. My understanding is that I have to generate an API key first or Claude Code won't let me in. Is that still true?**

Creating an API key isn't required. Claude Console users log in to Claude Code with their Console credentials, and they can sign in either with or without creating an API key. Run `claude` in your terminal and log in with your Console credentials.

One difference matters if you juggle several accounts. Claude Code stores a Console sign-in that has no API key outside the configuration directory, so separate `CLAUDE_CONFIG_DIR` directories don't keep two such sign-ins apart.